**Can I hardcode the log name in my checkpoint parser, or will Anthropic reissue it later?**

You can pin it. Each organization's Access Transparency transparency log (beta) has a fixed identifier called the origin, and it never changes for the life of the organization:

```
axt.anthropic.com/<your organization UUID>
```

The origin appears in every checkpoint, the short signed text document that Anthropic publishes as the log grows. A checkpoint states three things: the origin, the log's current size, and the root hash that commits to every leaf (one leaf per committed event). Build the origin yourself from the UUID on the Organization page of the Claude Console, rather than reading it from an API response. Endpoints and response shapes can still change during the beta.